Delegating seemed tidy to the builder of a wine-pairing recommender: hand the whole scoring run to a helper agent and let it report back. She suggests this while setting up `/claude-api hillclimb`, which improves a Claude-powered app round by round against a fixed eval.

The loop doesn't work that way. The runner, meaning the eval command itself, is started directly as a single `Bash` call with `run_in_background: true`. It is not wrapped in an `Agent` subagent. Backgrounding already keeps her conversation free, and a completion notification comes when the command exits.

One subagent does exist in the loop: the analyzer. It is the only one, and it can be spawned while the runner is still working in the background, whenever that is useful. In a one-shot headless `-p` run, the eval runs in the foreground instead.